**Haven't briefed the case yet. Can I still start cold-call-prep?**

The `cold-call-prep` skill in the Law Student plugin of Anthropic's claude-for-legal repository plans for that situation. If the student hasn't briefed the case yet, Claude is told to offer to run the plugin's case briefing skill before the cold-call prep:

```
/law-student:case-brief
```

The skill gives its reasoning in one sentence: "A brief is a cold-call prep tool too." The instruction is worded as an offer to brief first. Reading the case is a different matter, because the skill says that it can't help a student who hasn't read the case.